Wording for the Linked billing button, one of the two Claude buttons in the Claude Platform OAuth beta, is a single phrase: **Link your Claude organization**. This differs from the Claude sign-in button, which shares its design but lets the developer choose among six phrases, such as "Sign in with Claude" and "Continue with Claude". For Linked billing there is no list to choose from. Claude Platform OAuth is prerelease software, and its behavior can change during the beta.